**Android support in the Zoom Meeting SDK for Web**

The Zoom Meeting SDK for Web on Android depends on two version numbers: the Android OS version and the Chrome version. Most Android browsers are Chromium-based. Android 10+ has full support, and Chrome 112+ enables 720p in landscape mode. Firefox on Android is not supported, because it uses the GeckoView engine. These details are stated in the browser support reference of the Zoom plugin, a partner-built Claude plugin kept in the anthropics/knowledge-work-plugins repository.